**RBAC Group default settings for Claude Code**

Anthropic's beta organization API includes a resource called the RBAC Group default Claude Code managed settings. The default is defined by who receives it, and two conditions apply together. The first is the mode, which must be `rbac_groups`. The second is group membership: the member belongs to no RBAC Group that appears in `rbac_group_order`. A member who meets both conditions receives the default Claude Code managed settings.

The membership condition refers to the groups in `rbac_group_order` specifically. A member with no RBAC Group at all satisfies it, and so does a member whose groups are all absent from `rbac_group_order`.

One path serves the resource, and the HTTP method selects the operation:

```
GET  /v1/organizations/claude_code/managed_settings/rbac_group_default
POST /v1/organizations/claude_code/managed_settings/rbac_group_default
```

The GET endpoint is named Get RBAC Group Default Claude Code Managed Settings. It retrieves the default settings, meaning the ones given in `rbac_groups` mode to members outside every RBAC Group in `rbac_group_order`.

Changes go through the POST endpoint, Update RBAC Group Default Claude Code Managed Settings. It covers three actions: setting the default Claude Code managed settings, replacing them, and clearing them. Clearing is done with `null`, so removing the default uses the same method and path as writing it.